With the build file saved and `QuickStart.java` written, one terminal command remains before Claude's answer appears from the Anthropic Java SDK quickstart. The command follows from the build file. A project using `pom.xml` is a Maven project and passes the main class on the command line:

```bash
mvn compile exec:java -Dexec.mainClass=QuickStart
```

A project using `build.gradle.kts` already declares `mainClass = "QuickStart"` in its `application` block, so its command is the shorter one:

```bash
gradle run
```